**Q: Setting up a shared editor config for a team building on Claude in Python. Which VS Code setting makes the most of the SDK's types?**

Set `python.analysis.typeCheckingMode` to `basic`. With that value, VS Code displays type errors, which helps the team catch bugs earlier:

```json
{
  "python.analysis.typeCheckingMode": "basic"
}
```

The setting builds on how the Anthropic Python SDK is typed. Nested request parameters are `TypedDict`s and responses are Pydantic models, so both sides of a call like `client.messages.create()` carry type information. Those typed requests and responses provide auto-complete and documentation inside the editor, and the `basic` mode adds visible type errors in VS Code on top of that.